The App Store privacy details and privacy policy of an App Attest app should disclose data retention if the app calls a model like Claude Fable 5.2 or Claude Opus 5.6. For such calls to the Claude API, Anthropic keeps the request, with any earlier messages inside it, together with the response. The 30-day retention requirement behind this applies to the group known as Covered Models.